**What /sox-testing does**

`/sox-testing` is a skill that ships with the Finance plugin for Claude Cowork. It generates three kinds of output: SOX sample selections, testing workpapers and control assessments. The skill arrives already structured to list the controls to test and to build the testing workpapers, so a finance team can use it as a starting point. It sits in the plugin alongside other close and compliance skills.